**Memory and dreaming in Claude Managed Agents: questions and answers**

*What does dreaming do in Claude Managed Agents?*
According to the Code with Claude session on memory and dreaming, dreaming acts on an agent's memory. The listing for that presentation says it covers "how dreaming verifies and enriches memory between sessions," so verification and enrichment are the two functions attributed to it.

*When does dreaming take place?*
The Code with Claude listing places it between sessions, meaning in the gap that separates one of the agent's sessions from the next.

*How are memory and dreaming related?*
Memory is the thing being worked on, and dreaming is what checks it and adds to it. The presentation treats the two as a pair.

*What does that pair produce?*
Self-learning systems, in the presentation's framing. It names memory and dreaming as what turns Claude Managed Agents into systems of that kind.

*Is the presentation only about dreaming?*
No. Alongside its account of dreaming, the Code with Claude session walks through design considerations for memory architectures, so it addresses both the design of memory and the process that verifies and enriches it.